# How to add prompt caching to an existing Claude API integration

Prompt caching lets the Claude API read the repeated opening part of a request, called the prefix, at a reduced price. Cache breakpoints are the markers that tell the API what to cache. The setup takes little work.

**1. Choose who places the breakpoints.** Automatic caching places them for you. The alternative is the Claude API skill, which ships with Claude Code and can add caching to code that you already have.

**2. If you use the skill, give Claude Code one prompt:**

```text
/claude-api add prompt caching to this integration
```

**3. Look at where the breakpoints landed.** When Anthropic ran the skill on the code behind its caching measurements, the result was three explicit breakpoints: one on the system block, and one on each of the two most recent user turns. That layout describes one codebase, so read the changes that the skill makes to yours.

**4. Move text that varies by request.** A status line or similar text belongs at the end of the newest user turn, after the last breakpoint. When the conversation continues, resend every earlier turn as it originally went out. The old status lines stay in those turns, even though they are out of date.

**5. Check reads after later changes.** Some changes invalidate the cache, for example an edit to the system prompt or to a tool definition. After making one, confirm that cache reads have not dropped. If they have, use cache diagnostics, which shows the point where the prefix diverged.